**Can Claude only sort tickets by topic? We also need to flag urgent ones and send hard ones to specialists, and I figured that was a different kind of problem.**

It's the same kind of problem. Ticket routing with Claude is a classification task: Claude analyzes what a support ticket says and places it into categories that you have defined in advance. Topic, or issue type, is only one possible basis for those categories. They can also reflect urgency, the expertise required to resolve the ticket, or any other factor relevant to your support operation.

So flagging a "my site is down" message as urgent is classification by urgency, and sending a tricky integration question to a specialist is classification by required expertise. In each case the categories are predefined, and Claude chooses among them based on the ticket's content.